Booking a spin class takes three steps that Claude sends in one turn: click the search box, type the class name, press Enter. In a gym-booking assistant, the click fails, the code sensibly stops there, and it sends back only that one failure. The following request is rejected.

With the browser use tool (`browser_toolset_20260801`), every member `tool_use` needs a matching `tool_result`, even for actions never carried out. The Claude API returns `invalid_request_error` when a member call from an earlier turn is left unanswered. So the failed `left_click` gets its own error text, and the skipped `type` and `key` calls each receive this, carrying their own `tool_use_id`:

```json
{
  "type": "tool_result",
  "tool_use_id": "toolu_01FkP8rTz6uYh2mNq4LsXw7v",
  "toolset_name": "browser",
  "is_error": true,
  "content": "Not executed: an earlier action in this turn failed."
}
```

The loop can still stop executing; it just has to keep producing replies.